"Eligible, with restrictions for Covered Models" describes the zero data retention status of letting Claude request shell commands through the Messages API. The HIPAA status of the same feature is listed simply as eligible. The commands execute in the developer's environment, because the feature is client-side: Claude names a command and the application runs it. These data handling terms belong to the bash tool.